**Does your policy list workspaces? The answer picks the fix**

One question sorts out an attach failure in which the policy of a customer-managed encryption key (CMEK) omits the workspace on Claude Platform on AWS. A yes means putting the workspace into every list in the policy. For a brand-new workspace, that requires creating it without the key first, because a nonexistent workspace cannot be listed. A no means comparing the workspace's ARN with the condition that must match it and must stay in the policy: `aws:SourceArn`.